A separate grader agent can check an outcome against a rubric, and anything that fails is sent back for rework automatically. This arrangement is available as a managed agentic service. "Building verification loops in Claude Code with skills," dated July 22, 2026, named it as Rubrics in Claude Managed Agents and noted that it was in beta.